For video handling in the Zoom Video SDK for Web, four events are grouped under Video: `video-active-change`, `video-dimension-change`, `video-capturing-change` and `peer-video-state-change`. Tracking who is present uses the Participants group, made up of `user-added`, `user-updated` and `user-removed`, while `connection-change` stands alone under Session. This grouping comes from the quick reference table of events in the Zoom plugin for Claude.

```javascript
client.on('connection-change', (payload) => { /* handle */ });
```